**An increase request says approved, but nobody on my team clicked approve. Bug?**

*We're on Claude Enterprise. I thought that status always meant an explicit approval.*

Not necessarily a bug. In the Claude Enterprise Spend Limits API, `approved` means the spend limit increase request was resolved with approval, which covers three cases:

- An admin approved it explicitly.
- Another admin action raised the member's spend limit.
- Anthropic support raised a spend limit on your organization's behalf.

The `denied` status is narrower: an admin declined the request. A denial doesn't freeze the member's limit, because an admin can still raise it directly at any time. For your own automation, use the approve endpoint to resolve requests, since setting a limit directly does not transition a pending one.